**Decision guide: is Merch Maker a fit, and which way should you finish?**

*First question: do you match the audience?* Merch Maker, a plugin on the Claude marketplace that designs custom merchandise in the chat, is meant for people and teams who want branded merch without using a design tool or a print vendor. Its listing names a company ordering for staff, a club or event organiser, and a person making a gift as examples.

*Second question: how should the designs reach people?* Once you are ready, the plugin offers three routes.

- **Place an order.** You can order for yourself or for the team. Someone making a gift, or a company buying for its staff, could take this route.
- **Share a group-buy link.** With this link, everyone picks their own size. An organiser who does not know each club member's size could choose it for that reason.
- **Publish a small storefront.** This is the third route that the listing offers for your designs.

*Third question: where does the money change hands?* The chat is never the place for it. Checkout and payment happen securely on merchmaker.ai. The listing states that Merch Maker does not place an order or take payment on its own, and that the user is the one who confirms and pays on the checkout page. Expect to design in the conversation and then move to merchmaker.ai to complete a purchase.